Dana runs onboarding at a logistics firm and maintains a slide deck listing the add-ons and data connections that IT prepared for Claude. New staff rarely read it.

Claude Desktop on third-party platforms (3P) has a guided setup that covers this ground. In version 20.3155.0 or later, the app first asks a new user what kind of work they do. If that user has a connector, a plugin, or a plugin marketplace from the organization's configuration, Claude can then start the guided setup as the user's first task. In that task, Claude shows the user the plugins and connectors that the organization set up.

Dana should tell whoever watches usage that the guided setup sends requests to the organization's inference provider, just as any other task does.